**Fact sheet: where the advisor tool runs and with which models**

The advisor tool lets an executor model consult a higher-intelligence advisor model mid-generation. Use this sheet to confirm that a planned deployment is covered.

**Release status.** Beta, with the header `advisor-tool-2026-03-01`.

**Platforms.** All three offer it in beta:
- Claude API
- Claude Platform on AWS
- Claude Models on Google Cloud (Anthropic managed)

**Data retention.** The feature is eligible for zero data retention (ZDR), with restrictions applying to Covered Models. Advisor output is delivered in the API response, and nothing is stored on the server once the response is complete.

**Supported models.**

| Family | Model IDs |
| --- | --- |
| Fable | `claude-fable-5-2`, `claude-fable-5-1`, `claude-fable-5` |
| Mythos | `claude-mythos-5-2`, `claude-mythos-5-1`, `claude-mythos-5`, `claude-mythos-preview` |
| Opus | `claude-opus-5-6`, `claude-opus-5-5`, `claude-opus-5`, `claude-opus-4-8`, `claude-opus-4-7`, `claude-opus-4-6` |
| Sonnet | `claude-sonnet-5-6`, `claude-sonnet-5-5`, `claude-sonnet-5`, `claude-sonnet-4-6` |
| Haiku | `claude-haiku-5-5`, `claude-haiku-4-5-20251001` |

Finding two IDs in this table does not mean that they can be combined. The executor and the advisor have to form a valid pair.

**Configuration by product.** Messages API requests add a tool of type `advisor_20260301` to `tools`. Claude Managed Agents works differently: the advisor is chosen with the `advisor` setting of the agent's `multiagent` block, and the `max_uses` and `max_tokens` options are not offered there.